To spot a high-value contact, look for activity that stays consistent across multiple channels, because that pattern points to a champion or a highly engaged user. A different pattern, a spike in activity from a contact who had been dormant, means that something changed and that the reason should be investigated. These are relationship signals as interpreted by the Contact Signals guide in the contact-research skill of the partner-built Common Room plugin for Claude.